A Claude Code plugin can format code automatically after every Write or Edit tool call by shipping a script at `scripts/format.sh` and pointing a command hook at it. Because the script is bundled, its path starts from the installation directory placeholder `${CLAUDE_PLUGIN_ROOT}`.

```json
{
  "description": "Automatic code formatting",
  "hooks": {
    "PostToolUse": [
      {
        "matcher": "Write|Edit",
        "hooks": [
          {
            "type": "command",
            "command": "${CLAUDE_PLUGIN_ROOT}/scripts/format.sh",
            "args": [],
            "timeout": 30
          }
        ]
      }
    ]
  }
}
```

Once the plugin is enabled, this hook merges with user and project hooks. The JSON is saved in the plugin as `hooks/hooks.json`.